During a cleanup, a junior developer named Lucía sorted the lines at the top of a C++ file alphabetically. The Zoom-enabled kiosk app she works on stopped compiling right after.

Include order is the likely cause. The zoom-meeting-sdk-windows skill, in the partner-built Zoom plugin of Anthropic's knowledge-work-plugins repository, calls that order critical when compiling against the Zoom Meeting SDK for Windows. `<windows.h>` must come first, `<cstdint>` must come second, and the SDK headers follow in a specific order:

```cpp
#include <windows.h>
#include <cstdint>
// SDK headers follow, in their specific order
```

The skill also reports that the SDK headers have dependency bugs, including a missing `#include <cstdint>`. Lucía should restore the first two lines as shown, then take the required order of the SDK headers from the skill's Build Errors Guide at `troubleshooting/build-errors.md`.